**What is Circle Skills? I came across the name in the Claude marketplace.**

Circle Skills is a plugin listed in the Claude marketplace on claude.com, and its stated aim is to help developers ship stablecoin apps faster. According to its listing, the plugin has two parts. The first is a set of best-practice skills covering four areas: USDC payments, cross-chain transfers, wallets and smart contracts. The second is Circle's MCP server, which the listing says provides real-time SDK and documentation guidance. The listing page offers an "Add to Claude" link for the plugin.